Inside a grocery delivery app, Zoom's support chat runs as web content. The iOS engineer, Hana, needs the surrounding app to take part when a shopper closes the chat or gets passed to a person, and she wants to know what to hook up.

The `build-zoom-virtual-agent` skill, the Zoom Virtual Agent reference in the partner-built Zoom plugin for Claude (`anthropics/knowledge-work-plugins`), covers this with bridge handlers, which connect the web chat with native app code. It names three: `exitHandler`, `commonHandler` and `support_handoff`.

According to the skill, these are registered when native orchestration is needed, so the step is conditional. In the skill's lifecycle it is step four, after the SDK has been initialized and readiness confirmed through `zoomCampaignSdk:ready` or `waitForReady()`. Hana's app matches one of the skill's scenarios, mobile app WebView chat with a native close/handoff bridge, so she registers the handlers at that point.